# Four Claude Code plugin controls that aren't plain managed keys

Most Claude Code plugin policy keys are ordinary managed settings, delivered by administrators. Four are configured differently.

| Control | Where it's set |
| :- | :- |
| `enabledPlugins` | Any scope; managed settings lock it |
| `syncClaudeAiPlugins` | Managed settings, or a user's own user or local settings |
| `CLAUDE_CODE_DISABLE_OFFICIAL_MARKETPLACE_AUTOINSTALL` | Environment variable in the managed `env` block |
| `allowManagedModsOnly` | Option on a built-in plugin, under `pluginConfigs` in managed settings |

As policy, `enabledPlugins` force-enables a plugin with `true`, while `false` blocks it at every scope and hides it. A plugin from an unregistered or disallowed marketplace isn't installed by it.

`syncClaudeAiPlugins` requires Claude Code v2.1.273 or later. Setting it to `false` keeps terminal sessions from downloading and loading the plugins synced from claude.ai for each user's account. It can't single one out, so use `enabledPlugins` for that:

```json
{
  "enabledPlugins": {
    "<name>@synced": false
  }
}
```

With the environment variable set to `1`, interactive terminal sessions don't auto-register the official marketplace. An existing registration stays, and a machine that started once with the variable won't resume auto-registration after it's unset. The marketplace allowlist and blocklist already gate that registration on their own.

`allowManagedModsOnly` prevents installed mods from running their hooks unless they count as the organization's. Blocking installation of a plugin that contains a mod takes the marketplace keys instead.